A robotics engineer has an interview next week at a young company that makes a cooking assistant for home kitchens. Before going in, he wants to know who started it, when, and what they did before.

The company is Gambit Robotics, founded in January 2025 by Nicole Maffeo and Eliot Horowitz. Anthropic's case study on Gambit describes their backgrounds. Maffeo's experience spans finance, computer vision and ML (machine learning) infrastructure at Google AI research. Horowitz is the founder and former CTO of MongoDB and is the CEO of Viam. The two started Gambit to tackle the difficulties of everyday cooking, such as following a recipe with busy hands and timing several dishes at once. The product that the engineer would be working on is an AI kitchen device powered by Claude that guides people through recipes in real time.